Internal use is the limit of zero data retention (ZDR) for an eligible end customer that also serves Claude to customers of its own. An end customer is a customer of the company that builds on Claude Platform and offers ZDR under the Platform Zero Data Retention terms. For the models those terms cover, the company can give ZDR to that end customer's internal requests only. Everything else the end customer sends belongs in the workspace with 30-day retention, the same one used for end customers who aren't eligible.